**During sign-in to a managed MCP server, Claude Desktop's `main.log` names a rejected referrer host. I've never seen that. What do I change?**

Your identity provider finishes the sign-in from a different host than the one in its authorization URL, and that other host is the one being rejected. Copy the hostname that `main.log` names and add it to **Additional redirect referrer hosts** on the server's entry. If you deploy through MDM or a bootstrap configuration, the matching key on the `managedMcpServers` entry is:

```text
oauth.additionalRedirectReferrerHosts
```